A knitting-pattern designer sells an iPhone and Mac app that resizes garment patterns. Her planning notes from December list the harder job, redrafting a whole sweater for different yarn, as waiting until the app could reach Anthropic's stronger models.

Her app uses App Attest, so a Claude Platform change from January 5, 2027 applies to her. On that date, iOS and macOS apps that use App Attest became able to call Claude Opus 5.6 and the Claude Fable models.

Claude Opus 5.6 (`claude-opus-5-6`) is the suggested starting point for most workloads. Claude Fable 5.2 (`claude-fable-5-2`) is meant for demanding reasoning and long-horizon agentic work, or for cases where evals on Claude Opus 5.6 at higher effort still fall short. An organization that uses zero data retention should check the data retention requirements before choosing either model.